An irrigation planner for vineyards cancels and retries its request whenever the on-screen reasoning counter stands still for a few seconds. Hard scheduling questions to Claude Opus 5.6 get restarted again and again, and growers never receive a plan.

The watchdog is relying on the wrong signal. The counter is fed by the Claude API's estimated token count, a beta feature turned on with the `thinking-token-count-2026-05-13` header, which adds `estimated_tokens` to the `thinking_delta` events of a stream. These estimates follow no fixed rhythm. They come at irregular intervals, so a gap between two of them is no evidence that the response has stalled.

The developer should let the counter rest at its last total and stop treating that as a failure. If the app needs an idle timer, it should reset on every stream event, because the API sends events without text to keep the stream open while Claude thinks.